Before approving a teammate's request to remove a security sign-off, the lead developer of a used-bicycle-parts shop asks for a list of what would be lost. The teammate's answer is "nothing, I'll redo it afterward."

Clearing an attestation on the Security posture page in claude.ai has three costs. Its comment is deleted, including a comment that the member cannot see, and this cannot be undone. An attestation that is still in effect ends. Finally, redoing it is not assured, because the page does not always offer a way to attest on the control again. If the motive is a refused save, other steps come first: contacting the Anthropic account team when the organization cannot see the comment, or reloading the page when a comment couldn't be loaded, a case in which clearing might not end the message at all.